LinkSquares, a Claude plugin for legal intake and contract intelligence, includes four tools whose names refer to legal requests. They are `list_legal_requests`, `show_legal_request`, `legal_request_action`, and `legal_request_comment`. Managing legal requests is one of the activities that the plugin's Claude marketplace listing says users can carry out directly from Claude, and these four tools are among the 14 that the listing names.